An engineering lead at a marketing software company is considering adding AI-written messages to her own product. Her worry is volume: a demo with a few dozen emails tells her little about whether a model can carry the load of a busy commercial platform month after month.

Apollo, a sales engagement platform that uses Claude for its AI messaging, offers a point of reference. Anthropic's customer story about Apollo reported more than 5 million Claude-powered messaging actions per month on the platform. Apollo serves thousands of sales teams, from startups to enterprises, and in that story Claude 3.5 Haiku generated all of its AI-driven outbound messages, from personalized emails to follow-up sequences. The 5M+ monthly figure describes Apollo's usage as the story reported it.